Within their first 30 days, staff who use AI finish a training course under the example nonprofit policy from Claude Academy. The requirement sits beside the rule that a staff member reviews AI output before it is sent externally, published, or used in a decision about a person. Doing that review well is something people learn, and the course in question, AI Fluency for nonprofits, teaches it as Discernment.